The heading **External apps you signed in to with Claude**, found on claude.ai under **Settings > Account**, is where a user unlinks an app that they connected through Sign in with Claude (beta). Unlinking ends the sign-in connection, the record of the lasting link between that app and the user's Claude account. It can't be undone. To link again, the user has to sign in and approve offline access, which makes a new connection.